`getPhoneRecordings`, `phoneUserRecordings` and `getPhoneRecordingsByCallIdOrCallLogId` are the three Zoom Phone API operations for retrieving call recordings, as listed in `skills/rest-api/references/phone.md` of the partner-built Zoom plugin in anthropics/knowledge-work-plugins. The first gets call recordings and takes no path parameter. The second gets the recordings of the user named by `userId`. The third gets a recording by call ID, passed as `id` under the call logs path.

```
GET /phone/recordings                  getPhoneRecordings
GET /phone/users/{userId}/recordings   phoneUserRecordings
GET /phone/call_logs/{id}/recordings   getPhoneRecordingsByCallIdOrCallLogId
```